Claude Cowork is Anthropic's product for handing complete tasks to Claude. Once a user delegates a task, Claude works directly with three things: the files on that user's computer, the tools the user has connected, and the user's browser. The unit of delegation is the whole task, which Claude carries out using those files, tools and browser. Access to files and tools is prepared by setting up folder access and connectors.